`authenticateIfNeeded()` is a method on the model in Claude for Foundation Models, the beta Swift package for Apple's Foundation Models framework on the OS 27 betas. Under App Attest authentication, the first request on a fresh install attests the device with Apple, which takes a few seconds, once per install. Calling this method at app launch pays that cost up front. It throws if attestation fails, for instance with an unregistered client ID or an unsupported device. `session.prewarm()` also starts attestation but reports no errors, so prefer `authenticateIfNeeded()` when the app should react to failure.

```swift
let model = ClaudeLanguageModel(name: .sonnet5, auth: .appAttest(clientID: "clid_..."))
try await model.authenticateIfNeeded()
```